An organization running Claude Code inside another platform may find that the platform's model configuration wins over the organization's managed model settings, while the organization's `availableModels` allowlist still limits which models can be selected. This combination is expected when the embedding platform sets `CLAUDE_CODE_PROVIDER_MANAGED_BY_HOST`. The managed allowlist gives way only in the case where the host provides its own list.